Priya leads a small front-end team and keeps typing the same chat message to new hires: open VS Code, find the plugin list, search for our plugin, install it. Half of them get lost on the way.

The Claude Code VS Code extension has a URL for this job. Its `install-plugin` URL, `vscode://anthropic.claude-code/install-plugin`, takes the recipient directly to the install step for one specific plugin. Priya adds the required `plugin` query parameter, which holds the plugin's name as listed in its marketplace, and a `marketplace` parameter holding the marketplace's source:

```text
vscode://anthropic.claude-code/install-plugin?plugin=code-review&marketplace=anthropics/claude-plugins-official
```

She swaps in her own plugin's values and sends the link in place of the instructions. Each new hire still has to pick a scope in the plugins dialog before anything is installed.